A developer at a translation service is working in a terminal to apply for a setup in which customers' Claude requests on Amazon Bedrock aren't kept. The very first command fails with `FeatureEnabled`, and he wonders whether he has to stop and open a ticket.

He can carry on. The first AWS CLI step (version 2.42.0 or later) in requesting zero data retention (ZDR) for end customers on Amazon Bedrock is this command:

```bash
aws iam enable-outbound-web-identity-federation
```

It turns on outbound identity federation for the AWS account. With that setting on, AWS is able to confirm to Anthropic that the account belongs to the company making the request. A `FeatureEnabled` error reports that the setting was on already, so the step is done and he can move to the command that requests access and returns an application token.